The PubMed connector lets Claude search published studies. When a team drafts a clinical trial protocol with Claude, adding it counts as optional context. The required setup consists of the attached drug documents and data, the protocol template as a Markdown (.md) file, the sample Clinical Trial Protocol skill, and the Clinical Trials connector that searches ClinicalTrials.gov.